While trying out a market-research agent, an analyst's script quits at the first sign of trouble. She later finds that the agent carried on and produced its answer after her script had left.

A `session.error` event from a Claude Managed Agents (beta) session is no reason to exit, because the session may retry. The interactive loop for Anthropic's `ant` CLI (2.14.1 or later, with `jq`) reports the error and continues reading. The stream is opened with `--transform '{type,text:content.#(type=="text").text,err:error.message}'`, which copies `error.message` into a field called `err`. Inside the read loop, where `$event` is one JSON line:

```sh
case $(jq -r .type <<<"$event") in
  session.status_idle|session.status_terminated) break ;;
  session.error) printf '\n[Error: %s]\n' "$(jq -r '.err // "unknown"' <<<"$event")" ;;
esac
```

The error branch has no `break`, and it prints `unknown` when no message is present. Only the two status events end the loop.